Claude acts on a message from an MCP App only when the user agrees, so the wording has to be something a person can read and accept. Developers should write it as a plain request and include in it all the information that Claude needs. A shopping list app that asks for dinner ideas would name the items, such as milk, eggs, rice and spinach, in the request. This guidance applies to the `text` blocks that the app passes in the `content` field of `app.sendMessage`.